**The `onAuthorized` event**

`onAuthorized` is the Zoom Apps SDK event that a Zoom App listens for to learn of a successful authorization. The event carries two fields, `code` and `state`. The Zoom plugin's guest mode example in Anthropic's `knowledge-work-plugins` repository POSTs both as JSON to the app's own backend, at the sample route `/api/auth/token`, to exchange the code for tokens. It then upgrades the UI to full access.

```javascript
zoomSdk.addEventListener('onAuthorized', async (event) => {
  const { code, state } = event;

  await fetch('/api/auth/token', {
    method: 'POST',
    headers: { 'Content-Type': 'application/json' },
    body: JSON.stringify({ code, state })
  });

  showFullApp();
});
```